The official Google Meet transcription is the only automated record allowed in a Model Context Protocol (MCP) working group or interest group meeting. Third-party AI notetakers and meeting bots are not permitted. The prohibition comes from the MCP project's Code of Conduct, under which every group meeting runs.